A locked-down CI job or script calls for Claude Code to refuse actions rather than wait on a prompt. One permission mode behaves that way: file reads within the working directories and tools you pre-approved go ahead, and anything else that would prompt gets denied. One exception remains, since an installed mod can still approve some of those denied calls. The mode is `dontAsk`.